A backend developer who works all day in her editor and command line wants to know whether a newer model finishes shell-based jobs with fewer detours than the previous one.

A testimonial on the Claude Platform page speaks to this. It reported that in testing across GitHub Copilot CLI and VS Code, Claude Opus 5.5 used among the fewest tokens and steps measured. The more specific comparison concerns one of the two tools: "In VS Code, it solved more terminal tasks than Opus 5 in less than half the steps." She should read these as the tester's own results. The phrase is "among the fewest," not the single lowest, and the half-the-steps figure against Opus 5 was reported for VS Code.